# Design note: a stdio browser server after sessionless MCP

**Context.** Our Model Context Protocol (MCP) server runs over stdio and keeps a single browser instance in memory for as long as its process lives. SEP-2567 (created 2026-03-11, Final) removes protocol-level sessions in favor of explicit state handles, which are IDs that the server mints in a tool result and the model supplies on later calls.

**What breaks.** Nothing breaks mechanically in the default deployment. The process still has a lifetime, and dropping `Mcp-Session-Id` does not touch stdio servers because they never used that header.

**Why we are migrating anyway.** The SEP says such servers SHOULD NOT rely on process-lifetime state and SHOULD move to handles, for two reasons that apply to us:

1. The scope is undefined. The host application chooses whether our process maps to one conversation, one application launch, or something else, which is the same ambiguity that undermined HTTP sessions.
2. The behavior is not portable. HTTP has no process per client, so a design built on process lifetime cannot be offered equivalently over that transport.

**The bridged deployment.** Some users reach us through a gateway that bridges HTTP to stdio by spawning one subprocess per session. That gateway needs a different correlation key: it can route by authenticated principal, a cookie, or a gateway-issued header. SEP-2567 regards the choice as a transport-layer matter and defines none of these mechanisms.

**Timing.** The SEP specified a clean break, with sessions removed in the next spec version and no deprecation window. Any server or deployment that relies on session-scoped state remains on the older protocol version until its move to explicit handles is finished.

**Decision.** Add a `create_*` tool that returns a browser handle, and require that handle in every tool that acts on the browser.